The stream-first pattern in Claude Managed Agents means opening a session's event stream before sending the user message. It exists because the stream delivers only events that occur after it opens. In the Python SDK, the `send` call goes inside the block that holds the stream open, so the stream is live when the message arrives.

```python
with client.beta.sessions.events.stream(session_id=session.id) as stream:
    client.beta.sessions.events.send(
        session_id=session.id,
        events=[{"type": "user.message", "content": [{"type": "text", "text": "Review the auth module"}]}],
    )
    for event in stream:
        ...  # process events
```